A breaking change to a distributed Claude Code slash command calls for a major version (X.0.0), with every break documented, a migration guide provided and the old version supported briefly. New features that stay backward compatible go into a minor version (x.Y.0), which is announced and comes with refreshed examples. Bug fixes without user-facing changes ship as a patch (x.y.Z), with the changelog updated and security fixes given priority. This scheme is the version strategy from the marketplace-considerations reference of the command-development skill in Anthropic's plugin-dev plugin.